# Tools that always ask: `anthropic/requiresUserInteraction` in Claude Code

Claude Code connects to external tools through the Model Context Protocol (MCP), and an MCP server describes each tool in its `tools/list` response. A server author can flag a tool there so that Claude Code requires explicit approval before running it. The flag is `_meta["anthropic/requiresUserInteraction"]`:

```json
{
  "name": "grant_access",
  "description": "Requests access to a protected resource",
  "_meta": {
    "anthropic/requiresUserInteraction": true
  }
}
```

Only the JSON Boolean `true` counts. Claude Code ignores any other value.

## What changes for a flagged tool

The permission prompt appears on every call that Claude makes to the tool. This holds in the `acceptEdits`, `auto`, and `bypassPermissions` permission modes, and it holds when an allow rule matches the tool. The prompt has no "don't ask again" option. Two situations produce a denial in place of a prompt: `dontAsk` mode, and a `-p` run in which nothing is available to answer.

Remote Control and applications built on the Agent SDK normally let a person approve a tool call with one tap. For a flagged tool, Claude Code withholds that one-tap action and presents the full permission prompt, so the approval comes from a person who answered it.

## When to use it

The annotation suits tools whose permission prompt is the purpose of the call. A consent step and an access-grant step are the typical cases: if either were approved automatically, no human would ever have agreed. The flag applies to one tool at a time, and the server's unflagged tools follow their normal permission behavior.